Amara builds websites for local shops. She asks Claude in Cowork to fix a client's contact page and send the change to GitHub. The fix is done, and then the command output shows:

```text
remote: Cowork blocked this request: only git clone, git fetch and plain downloads from GitHub work here, not git push, other uploads or Git LFS. To push or upload, use a terminal on your own computer.
```

This line means Cowork blocked the `git push`, because `github.com` is download-only in a task. The block is absent when **Which sites to allow** is **Any website**, when the organization's **Domain allowlist** is **All domains**, or when the organization deploys Claude Desktop with its own model provider.

Amara follows the message. She has Claude make the changes in a folder she connected to the task, opens a terminal on her own computer, goes to that folder, reviews the changes, and commits and pushes them herself.